Wiping the namespace is the wrong response when a Helm install of a Claude Enterprise MCP tunnel fails with a hook error. The `mcp-tunnel` Secret in it may contain a certificate authority (CA) that the tunnel already has, so keep both. Correct the cause and then run setup again, a procedure that says when `helm uninstall` is appropriate. For a pod that never started, `kubectl -n mcp-tunnel describe pod <pod>` names the problem. Otherwise it appears in `kubectl -n mcp-tunnel logs job/mcp-tunnel-setup`, the setup Job's log. The commands assume the install name `mcp-tunnel` and, for research preview tunnels, release 3.0.0 or later.